A developer building a desktop coding assistant wants its settings screen to show whether sandboxed commands can see the tools installed in the user's Windows profile. She looks for an on/off option and finds none.

Anthropic Sandbox Runtime (srt), whose Windows support is in alpha, treats the recorded profile read grant itself as the switch. That grant is read access kept on disk for per-user tool directories, and `initialize()` never creates it. If it was skipped at install or removed with `srt-win profile forget`, a session behaves exactly as it would without the feature. To show the state, she calls:

```typescript
SandboxManager.getWindowsProfileRead()
```

The call returns `'absent'` when no grant is recorded and `'granted'` when a current grant exists. To turn the feature on, the user runs `grantWindowsProfileRead()` or `windows-install`.